**Bringing Claude Desktop's MCP servers into Claude Code on a Linux or Windows machine**

Linux and Windows users who wanted to add MCP (Model Context Protocol) servers from Claude Desktop to Claude Code gained command-line support for it on January 5, 2027. The change shipped in Claude Code 2.1.359, which added both platforms to an existing subcommand of `claude mcp`. Its full name is `claude mcp add-from-claude-desktop`.